`RULE_REVIEWS.json` and `RULE_REVIEWS.md` hold a person's verdicts on individual business rules in the code-modernization plugin; `/code-modernization:modernize-review` writes them. When they exist, the `modernize-brief` command honors them. A rule marked `wrong` or `discuss` never enters the brief's Behavior Contract (the rules that must be proven equivalent) as settled behavior. Each such rule is listed in section 7, Open Questions, with the reviewer's note, and the phase that covers the rule's module is blocked on it. A rule marked `confirmed` counts as confirmed by a person.